**Q: I remember an unwritable `/workspace` making Claude Code self-hosted sessions fail after the runner picked them up. Now the runner itself won't start. Did something change?**

Yes, and the dividing line is v2.1.225. Before that version, the self-hosted runner didn't check its base directory (`--base-dir`, default `/workspace`) at startup. A runner with an unwritable base directory started anyway, and the misconfiguration failed sessions after pickup. From v2.1.225 on, the runner checks at startup and exits with `cannot create or write to base directory`, so the mistake stops the runner instead of failing sessions. To resolve it, fix the directory's ownership or point `--base-dir` at a writable path. Self-hosted environments are in public beta on Team and Enterprise plans.